**Error handling for the plugin access endpoints**

*Writing a wrapper around `installation_settings` in the Claude Enterprise Plugins API. Which bad inputs should I map to friendly messages?*

Installation settings control who can use an organization-owned plugin, and three input mistakes are worth handling:

| Input | Status |
| --- | --- |
| The plugin is member-owned (it has shares instead) | `404` |
| `{target}` is neither the literal `organization` nor an `rbac_group_` ID | `400` |
| You set a group that your organization can't see | `404` |

Since two causes share `404`, check both the plugin's ownership and the group. Valid group IDs come from `GET /v1/organizations/rbac_groups`, which needs the `read:rbac_groups` scope. For a member-owned plugin, `GET /v1/organizations/plugins/{plugin_id}/shares` shows who it was shared with, and shares are read-only in this API.